**Q: Can a tool hand Claude one piece of a long manual rather than the whole document? And what happens if it asks for a part that doesn't exist?**

It can. The Claude Cookbook's Cost Optimization example for the Claude API includes a Python handler for a `read_manual` tool that returns a single part of a long Markdown manual:

```python
if name == "read_manual":
    return _manual_section(args.get("section", ""))
```

The `_manual_section` function scans the manual's `##` and `###` headings. It matches the query against a heading's number, such as '6' or '5.2', or against a keyword in its title. On a match, it returns the text up to the next heading of the same or a higher level.

An unmatched query returns "No matching section. Contents:" followed by the top-level section headings. The handler exists in the dispatcher, but `read_manual` isn't among the agent's 12 initial tool definitions.